# Runbook: catching up on access events after the Compliance API was off

**When to use this.** The Compliance API was switched off for a period, and an export job missed the Access Transparency events (`anthropic_access` activities, one per human view of covered content by Anthropic personnel). Nothing was lost: switching off blocks reading, while Anthropic continues to record.

1. **Turn the Compliance API back on.** The Activity Feed then returns the events recorded in the meantime.
2. **Pick a credential.** A Compliance Access Key or an Admin API key can read the feed. An Admin API key must be created after the Compliance API is turned on; one made earlier can't read it.
3. **Confirm that reading works** by fetching up to 50 events:

```bash
curl --fail-with-body -sS -G \
  "https://api.anthropic.com/v1/compliance/activities" \
  --data-urlencode "activity_types[]=anthropic_access" \
  --data-urlencode "limit=50" \
  -H "x-api-key: $ANTHROPIC_COMPLIANCE_ACCESS_KEY" \
  -H "anthropic-version: 2026-10-21"
```

4. **Narrow to the missed period** with the feed's ordinary date filters, `created_at.gte` for the start and `created_at.lt` for the end.
5. **Page through the results** as for any other activity type, using the shared envelope of `has_more`, `first_id` and `last_id`.

**Mind which time you filter on.** The filters name `created_at`, the RFC 3339 time at which Anthropic recorded the event. The time of the view itself is `accessed_at`, also RFC 3339, which might precede the event's appearance in the feed. Visibility normally follows `created_at` closely but can lag, so recheck the most recent part of the range later.